A Slack administrator at a medical billing firm added Claude to just two engineering channels, and she now hunts through the admin pages for a way to switch off its ability to look through the rest of the workspace.

Claude Tag, the Claude app that works in Slack channels, can search every public channel in a connected Slack workspace by keyword. That includes public channels it was never added to, so joining only two channels doesn't confine the search. No admin setting turns this search off, which is why she can't find the switch.

The control that does exist is a limit on scope: an Owner of the Claude organization can restrict the search to channels Claude is in. She should ask an Owner to apply that limit. Private channels need no such step for search, because Claude never searches them.